Prompts, Claude's responses, attached images and PDFs, and the file names or metadata tied to message content are the places in Claude API traffic where identifiable health details usually sit. When health information can be linked to an individual, it is protected health information, or PHI. Note that the list covers output as well as input, and labels such as file names as well as file contents. An organization that handles PHI through the Claude API uses the HIPAA readiness arrangement.